# Worked Example: Placing a Join Action in the Zoom Plugin's Android Architecture

Suppose a developer is planning the join action for an Android app that uses the Zoom Video SDK, following the Android architecture in the Video SDK skill of the partner-built Zoom plugin. The plugin is published in Anthropic's knowledge-work-plugins GitHub repository.

**Which component does the UI call?** In this architecture the Android UI layer calls the Session ViewModel/Controller, so the developer routes the join action there. The controller is the component that talks to both the Zoom Video SDK for Android and the Token API.

**Where does a token come from?** The developer follows the plugin's token path. It starts at the Session ViewModel/Controller, goes to the Token API, and continues to a server-side JWT (JSON Web Token) signer. The signer is the element that uses the Video SDK app credentials.

**Could the app sign the token itself and skip the server?** The plugin's design guidance rules this out. It says token creation should stay strictly on the backend side, which matches the signer's server-side position in the path.

**How is the join represented?** The guidance says, "Treat join/start-media/leave as explicit state transitions." The developer models joining as one transition, starting media as another and leaving as a third.

The resulting plan has the UI calling the controller, the controller reaching the backend through the Token API and reaching Zoom's SDK directly, and join recorded as a defined change of state alongside start-media and leave.